**Will any spare organization work for testing?**

Not necessarily. An extra Claude organization is suitable for trying out customer billing only if it pays Anthropic directly, either on invoiced billing or with credit that is able to pay for these requests. The reason for using a second organization at all is to check whether a charge lands on it or on the developer's main one. In Linked billing, the Claude API beta that bills requests to a customer's organization, this developer-owned second organization is known as the test customer.